To stop its worker between jobs, a solar-panel installer's developer planned to add a timer that kills the loop after the quote-drafting agent has probably finished. Guessing at a duration is unnecessary.

The Claude Managed Agents work poller, which claims items from a self-hosted environment's queue, can end on its own. With `drain=True`, iteration stops as soon as the queue is empty. With `block_ms=None`, polling is non-blocking. A worker woken by the `session.status_run_started` webhook sets both, and the standard Python configuration adds `reclaim_older_than_ms=2000`, the option that re-claims items leased to a dead worker:

```python
async for work in client.beta.environments.work.poller(
    environment_id=environment_id,
    environment_key=environment_key,
    block_ms=None,
    reclaim_older_than_ms=2000,
    drain=True,
    auto_stop=False,
):
    ...
```

Each `work` item then goes to `handle_item()`. That method force-stops the item itself, which explains `auto_stop=False`. When the loop exits, the background task is done until the next webhook delivery.